**Q: Surely ticking a "Send me the newsletter" box means Claude needs pixel coordinates for it? That's how my old screen bot worked.**

It doesn't have to with the browser use tool (`browser_toolset_20260801`). The `form_input` member sets a form element's value directly, and its `target` is a `RefTarget`: an element reference like the `[ref_2]` tags that `read_page` and `find` return. A coordinate isn't the shape this member takes.

For your checkbox, `value` is a `boolean` such as `true`. For a select, `value` is the option's value or its visible text, so your executor (the application code running the browser) has to match on either. Overall, `value` can be a `string`, a `number`, or a `boolean`.

If the box signals consent, such as accepting terms, have a human confirm before your executor runs the call.